**Q: I administer our Claude organization. What controls do I get over the web pages that engineers generate from Claude Code sessions?**

Those pages are called artifacts, and Anthropic's June 18, 2026 beta announcement lists three kinds of admin control. For access, you have an organization toggle and role-based scoping. For how long artifacts are kept, you can set retention policies. For oversight, you get visibility into artifacts through the Compliance API. These controls sit alongside the default that each Claude Code artifact is private to its author. At the time of the announcement, the feature was in beta for Team and Enterprise organizations.